**Checking which external tools Claude can connect to in an M365 add-in**

To find out which external tools are on offer while working with Claude in Excel, PowerPoint, Word, or Outlook, look below the chat input for the **+** button. Click it, then choose **Connectors**, and the available options appear. These two steps are the same in any Claude for M365 add-in, so the path you use in Claude for Word also works in Claude for Outlook.